"Zero Trust for AI Agents," Anthropic's security guide, treats identity and authentication as the foundation for every other security capability. Without verifiable identity, it says, an organization cannot enforce access controls, maintain audit trails, or attribute actions to specific agents. Agents that lack distinct identities operate in an "attribution gap," where enforcing Least Agency becomes impossible. Least Agency means that agents receive only the access required for their specific function.